**Do I have to pay for a pricier Claude model to get the big context window? What does each current model cost?**

No. Every model in the current lineup, Claude Fable 5.2, Claude Opus 5.6, Claude Sonnet 5.6 and Claude Haiku 5.5, offers a 1M-token context window and 128K max output on the synchronous Messages API.

Base prices per million tokens are where they separate:

| Model | Input | Output |
| :---- | :---- | :---- |
| Claude Fable 5.2 | $8 | $40 |
| Claude Opus 5.6 | $4 | $20 |
| Claude Sonnet 5.6 | $2 | $10 |
| Claude Haiku 5.5 | From $0.10 | From $0.50 |

Each step from Sonnet to Opus to Fable doubles the rate. The Claude Haiku 5.5 figures are given as "from" prices, so treat them as starting points.